Claude Code in the terminal is one of the places that count as local mode for a Claude Enterprise organization with the HIPAA configuration applied. Members whose seat includes Claude Code can use it. The organization's Business Associate Agreement (BAA) with Anthropic covers a terminal session on two conditions: the member signs in with their Claude Enterprise account, and Claude Code connects directly to Anthropic instead of going through a cloud provider or gateway.